**Q: I already know which directory connector I care about. Am I right that Anthropic's organization API lets me fetch just its block, without pulling the whole list?**

Yes. Anthropic's beta organization API has a Get Connector Request Block endpoint for this case. It retrieves the organization's Connector Request Block for one directory connector, meaning the record that blocks that connector for the organization. Put the connector's `directory_connector_id` in the path and send a `GET`:

```
GET /v1/organizations/connector_request_blocks/{directory_connector_id}
```

The same path serves two other operations, so the HTTP method matters: `POST` sets the block and `DELETE` removes it. The list of all the organization's blocks comes from a `GET` on the path without the ID.